Anthropic's client SDKs and the `ant` CLI shipped new versions on October 21, 2026 that send Claude API version `2026-10-21` by default:

| Client | Version |
| --- | --- |
| Python SDK | 2.0.0 |
| TypeScript SDK | 1.0.0 |
| C# SDK | 13.0.0 |
| Go SDK | 2.0.0 |
| Java SDK | 3.0.0 |
| PHP SDK | 1.0.0 |
| Ruby SDK | 2.0.0 |
| `ant` CLI | 2.0.0 |

Upgrading brought more than the new default, because these versions also included breaking changes that do not depend on the API version.